# Review comments: a Python script that lists Claude Tag Bundle attachments

The pull request adds a script for the Claude Tag API, a beta for Claude Enterprise organizations. Its description reads: "Prints everything that Claude can access in our support channel."

```python
client = anthropic.Anthropic()

targets = client.beta.organization.claude_tag.bundles.targets.list(
    "capp_011CZkZjLP1cWxj5EtMmdgbq"
)

for target in targets:
    print(f"{target.id}: {target.type}")
```

**Pagination: approved.** The target list is paginated, and iterating with `for target in targets:` in the Python SDK fetches further pages as needed. No manual page loop is required.

**Credentials: approved, with a note.** Run it with an Enterprise Admin API key in `ANTHROPIC_API_KEY`. The `read:claude_tag` scope is enough for audit work.

**Direction of the query: change requested.** A Bundle is a named set of access, and its targets are its attachments to channels and workspaces. This call starts from one Bundle's `capp_` ID. The API offers no endpoint that starts from a channel or workspace and returns its Bundles, so answering a question about the support channel means listing the targets of each Bundle.

**Matching: change requested.** Printing the `btgt_` ID and the type doesn't identify a channel. A `slack_channel` target holds an `slch_` ID in `slack_channel_id`, and a `slack_workspace` target holds an `slws_` ID in `slack_workspace_id`. Both carry `created_at`. Because a workspace target extends to that workspace's channels, the script must check the support channel's workspace too.

**Description: change requested.** Remove the word "everything". Targets don't show all of Claude's access.